**Questions and answers: launch options that change which memory files Claude Code loads**

Memory files here means CLAUDE.md instruction files, personal `CLAUDE.local.md` notes, and the rule files in `.claude/rules/`.

*Which switch makes Claude Code read memory files from a directory added with `--add-dir`?*
The `CLAUDE_CODE_ADDITIONAL_DIRECTORIES_CLAUDE_MD` environment variable does:

```bash
CLAUDE_CODE_ADDITIONAL_DIRECTORIES_CLAUDE_MD=1 claude --add-dir ../shared-config
```

*Will the variable still be set at my next launch?*
No, not with the command above. In Bash or Zsh, the inline form covers one launch. For every session, add the variable to the `env` block in `~/.claude/settings.json`.

*What comes in from the added directory once the variable is set?*
Claude Code loads that directory's `CLAUDE.md`, `.claude/CLAUDE.md`, `CLAUDE.local.md`, and `.claude/rules/*.md` files. Rules that set a `paths` field, which limits a rule to matching files, are the exception and do not load from an added directory.

*What happens if I exclude `local` from `--setting-sources`?*
The added directory's `CLAUDE.local.md` is skipped, even with the variable set.

*And if I exclude `project`?*
Claude Code skips the project rules in `.claude/rules/`.

*Has excluding `project` always skipped every project rule?*
No. Before Claude Code v2.1.211, rules that load on demand still loaded when `project` was excluded. Path-scoped rules and rules in nested `.claude/rules/` directories were among them.